# Support thread: "My settings look the same, but the defaults moved"

This fictional exchange between two colleagues took place in late May 2025 and concerns the Claude Messages API and the Claude Console.

**Developer:** My requests never set `top_p`, the nucleus sampling parameter. Did its value change for me?

**Colleague:** It did. On May 22, 2025 the Messages API default went from 0.999 to 0.99 for all models. Anthropic's stated aim was to raise answer quality and reduce tool errors. To get the earlier value back, send it yourself:

```json
"top_p": 0.999
```

**Developer:** I also turn on extended thinking, where the model thinks step by step before answering. Can `top_p` be combined with that?

**Colleague:** Since the same May 22 release, yes, for values between 0.95 and 1. Both 0.99 and 0.999 fall inside that range, and 0.9 does not.

**Developer:** One more surprise. With Claude Sonnet 4, the thinking text reads like a digest.

**Colleague:** That is the default for the Claude 4 models launched on May 22, Claude Opus 4 and Claude Sonnet 4. They return a summary of the thinking process. The complete thinking comes back encrypted, in the `signature` field of the `thinking` block.

**Developer:** Last item: a prompt I saved in the Console in January shows temperature 0, and a new one shows 1.

**Colleague:** The Console default for new prompts switched from 0 to 1 on February 24, 2025, to match the API's default temperature. Prompts that were already saved kept their settings.